A travel booking site uses Claude to run the test suite for its search package. The developer already told Claude that the job had started, using a `tool_result` with `"status": "running"`. Now the job has finished cleanly, and she is unsure which status value to put on the output.

Anthropic's async tool loop tutorial, which calls the Claude Messages API directly and runs slow tools in the background, uses none. The final result of a background call that succeeded is a `tool_result` block with the original `tool_use_id` and the output as `content`, with no `status` field. In Python, where `future` is the finished `concurrent.futures` future of the call:

```python
{
    "type": "tool_result",
    "tool_use_id": tool_use_id,
    "content": future.result(),
}
```

A run that completes and reports a failing test, such as "227 passed, 1 failed (test_login)", takes this shape too, because the call returned without raising.